**Field names for answering a paused tool call?** Claude Managed Agents, Go SDK. Terse is fine.

Send a `user.tool_confirmation` event for each call whose `evaluated_permission` (Go: `EvaluatedPermission`) is `"ask"`, the outcome that means the call is waiting for approval. It takes these fields:

- `tool_use_id` (Go: `ToolUseID`): the ID of the tool-use event you are answering.
- `result` (Go: `Result`): `"allow"` or `"deny"`.
- `deny_message` (Go: `DenyMessage`): your explanation when you deny.

As JSON, a denial looks like this:

```json
{
  "type": "user.tool_confirmation",
  "tool_use_id": "sevt_011CZkZcNqT9bT4Xuw6Zr3Mo",
  "result": "deny",
  "deny_message": "Use the staging project."
}
```

When several calls are waiting, one `events` request can carry all of the confirmations. Managed Agents is in beta, under the header `managed-agents-2026-04-01`.